**When the supervisor itself stops**

The supervisor is the service that runs Claude Code background sessions for agent view (research preview). It can stop, for example when its process is ended from outside Claude Code. On macOS and Linux, your background sessions then stop too, unless a new supervisor connects within about a minute. Start a replacement from your shell:

```bash
claude agents
```